**Where domain, language and logging are set in the Zoom Meeting SDK**

Logging in the Zoom Meeting SDK on Linux is switched on with `enableLogByDefault`, and `uiLogFileSize` holds the log file size in MB, 5 by default. Crash dumps are enabled by `enableGenerateDump`. The web domain "https://zoom.us" goes in `strWebDomain`, and a language such as `LANGUAGE_English` goes in `emLanguageID`. The remaining fields are `strBrandingName`, `strSupportUrl`, `rawdataOpts`, `obConfigOpts` and `wrapperType`. The Zoom plugin's reference shows all of them as members of the InitParam structure, `tagInitParam`.

```cpp
bool enableGenerateDump;            // Enable crash dump
bool enableLogByDefault;            // Enable logging
unsigned int uiLogFileSize;         // Log file size (MB, default: 5)
```